**Type of `AsyncTools` on Go session params? Writing a helper that returns it.**

In Anthropic's Go SDK, the `AsyncTools` field of `anthropic.BetaSessionNewParams` has the type `anthropic.BetaManagedAgentsSessionAsyncToolsParamsUnion`. It is a union struct, so you pick a variant by setting one of its `Of...` fields to a pointer. The minimal Claude Managed Agents example uses `OfEnabled`, which turns async tools on as the session is started. A helper could look like this:

```go
func asyncToolsOn() anthropic.BetaManagedAgentsSessionAsyncToolsParamsUnion {
    return anthropic.BetaManagedAgentsSessionAsyncToolsParamsUnion{
        OfEnabled: &anthropic.BetaManagedAgentsSessionAsyncToolsEnabledParams{},
    }
}
```

Use it as `AsyncTools: asyncToolsOn()` in the params that you hand to `client.Beta.Sessions.New`. The union itself is passed by value, and only the variant inside it is a pointer.